**What is `cma-dispatcher`, and why am I stopping it first?**

*I inherited a self-hosted Claude Managed Agents cluster and have to restore its database.*

`cma-dispatcher` is the Deployment for the dispatcher, which manages sandboxes. Stopping it and ending the sandbox pods is the first step of the Kubernetes database swap, ahead of stopping the servers. Run these commands for each environment, putting that environment's namespace after `-n`:

```bash
kubectl -n cma scale deployment cma-dispatcher --replicas=0
kubectl -n cma wait --for=delete pod -l anthropic.com/role=dispatcher \
  --field-selector=status.phase=Running --timeout=2m
kubectl -n cma delete pod -l anthropic.com/role=sandbox
```

The first command scales the dispatcher to zero, the second waits up to two minutes for its running pods to go away, and the third deletes the sandbox pods. Swapping without stopping everything can cost newer sessions their files before you copy them.